An admin's script gives Claude new tools across a Slack workspace while sessions there are still running. Those sessions are told that their access changed, and sessions in a channel are told the same when the tools are given to that channel. Claude Tag does this after a Bundle, its named set of access, is attached through the Claude Tag API, a beta limited to Claude Enterprise organizations.